Keeping workflows distinct is a stated part of how the TikTok Ads Optimizer - Automations.app plugin handles commerce audits. TikTok web/app Catalog Ads are audited, and so are eligible TikTok Shop campaigns, but their workflows are not mixed together. In this Claude marketplace plugin, the read-only skill responsible for both audits carries the name tiktok-ads-catalog-commerce.